**Q: No NuGet or Gradle variable from `windowsProfileReadEnv`. How do I get those configs into an srt sandbox?**

`windowsProfileReadEnv`, the Anthropic Sandbox Runtime function that points sandboxed tools at your config in the Windows alpha, returns nothing for either tool.

For NuGet, no variable names the user file. Pass `--configfile`, or keep a `NuGet.Config` in or above the project.

For Gradle, no variable names `gradle.properties`, and `GRADLE_USER_HOME` would move the caches too. Pass the properties as `ORG_GRADLE_PROJECT_<name>` variables or with `-P`.